Putting plugins and connectors, agents and products, and service partners in one location was the point of an Anthropic launch dated September 23, 2026. On that date the company said these three categories were now gathered together and available, with the offering live "starting today." The name Anthropic gave this combined destination is the Claude Marketplace.